**Why a second set of settings raised no alarm**

Marisol, a systems administrator at a game studio, knows that the artists' workstations have their own Claude Code managed settings in addition to the Claude Desktop policy. She expected warnings about the overlap and saw none, so she suspected broken reporting.

Silence can be the correct result. Claude Desktop 5.1231.0 or later asks Claude Code whether it applies the policy values that Claude Desktop sent. If the answer is no, Claude Desktop compares the organization's policy with the managed settings that Claude Code applies instead. When those settings hold every limit from the policy, there is no message, no warning, and no event.

Silence doesn't prove full coverage, though. The check also passes when Claude Code applies at least one of the sent values, so part of Marisol's policy could still be left out.